A developer on a spreadsheet-copilot team selects the company's Amazon S3 bucket for a workspace. The Claude Console then shows the bucket as **Active** in **Storage destinations**, yet the bucket is empty. She can't tell whether the label is wrong or the setup is broken.

Both observations can be true after a successful setup. With customer-owned storage in Enterprise Frontier Safeguards (EFS, in beta), a bucket can show as **Active** before the change takes effect, so **Active** doesn't mean that objects are arriving. The Admin API behaves alike: neither the `active` status nor reading the workspace back shows that an attach has taken effect.

To confirm that Sealed Safety Data is reaching the bucket, send test requests with no sensitive data until new objects arrive under `slab/` or `safeguards-data/slab/`, then wait 10 more minutes. If another workspace already uses the bucket, ask your Anthropic account team first.